**Q: OAuth login from Claude.ai to our MCP server worked fine for ages, then quit after January 8, 2026. What are we supposed to do about it?**

A: That date matches Claude.ai's removal of the path-aware authorization server metadata fallback for servers without Protected Resource Metadata (PRM). A draft announcement in Anthropic's anthropics/claude-ai-mcp repository gives two steps for Model Context Protocol (MCP) servers whose OAuth authentication stopped working after January 8, 2026.

First, implement PRM, updating the server to support the standard OAuth discovery flow defined in the 2025-11-25 MCP Authorization specification. Second, review the authorization server metadata to ensure that the OAuth endpoints are correctly defined and discoverable via PRM. For help with the migration, the draft says to open an issue in that repository.